# Types and model names in the early Anthropic TypeScript SDK

A TypeScript SDK describes an API partly through its types and partly through its examples. In July and August 2023, the Anthropic TypeScript SDK (anthropic-sdk-typescript) changed both across three releases.

The examples moved first. Version 0.5.4, released on 2023-07-11, updated the API examples so that they referenced the claude-2 model. That release note concerned sample code and recorded which model the examples named at that date.

Eight days later, version 0.5.7 (2023-07-19) brought two changes to types. One concerned the model param, the request parameter that names the model to call. An enum is a type that lists named values, and this release added a flexible enum to that parameter. The other change concerned the client: its `ClientOptions` interface was exported, which made the name available to application code. An interface, in TypeScript, is a named description of an object's shape. A companion export followed in 0.6.1 on 2023-08-23, when the `RequestOptions` type was exported too.

Streaming received attention in version 0.6.0, released on 2023-08-12. Streaming delivers a reply in parts as it is produced, and the parameters for such requests are called streaming params. Their types were improved in that release.

These dates help in reading old code. A file that imports `ClientOptions` from the SDK was written for 0.5.7 or later. A project locked at 0.5.8 has the flexible model enum and the `ClientOptions` export but lacks the improved streaming params types, which arrived only with 0.6.0.